An engineer on a ticket-resale bot finds an access token in an old snapshot of the agent's notes. She hesitates to erase it, because she is still working out who wrote it there and on which day, and fears losing that record.

Redaction in Claude Managed Agents memory stores (beta) separates those two things. A memory version is the immutable snapshot made at every change to a memory. Redacting a version strips its content while the audit trail, meaning who did what and when, stays in place. That split is why redact fits compliance workflows. In Python, with `version_id` naming the old snapshot and `store` its store:

```python
client.beta.memory_stores.memory_versions.redact(
    version_id,
    memory_store_id=store.id,
)
```

The call isn't possible on a version that is still a live memory's current head. Such a memory must be updated or deleted first.